**`scriptPath` in `WorkflowOutput`**

`scriptPath` is an optional string field in `WorkflowOutput`, which the `Workflow` tool returns in the TypeScript Agent SDK. It holds the path to the persisted workflow script for that run. The file at this path can be edited, and passing the path back as `scriptPath` on another invocation reruns the workflow with no need to send the script again.

```typescript
// Excerpt of WorkflowOutput
scriptPath?: string;
```